**Can math-proof run hands-off, and is it safe to do that on my everyday laptop?**

Anthropic's math-proof plugin for Claude Code can run unattended when the problem is in a file:

```
claude -p "/math-proof:siege problem.md" --model claude-opus-5-5 --effort high \
  --dangerously-skip-permissions
```

The same form works for `/math-proof:solo`. Running that command directly on an everyday laptop goes against the README's caution. The judge in `siege`, the sub-agent that directs the rounds, runs model-written Python on your machine through Claude Code's shell tool. The README says to use `--dangerously-skip-permissions` only in a disposable container or VM, as a non-root user, and otherwise to approve the judge's commands by hand.